**Authorization and trust in MCP Events**

The Events extension for the Model Context Protocol (MCP), defined in SEP-3415 (created 2026-10-05) for protocol revision `2026-07-28` and later, follows tools on two security points. Authorization uses the same MCP principal that tools use. Event payloads, the content delivered when something happens upstream, are untrusted data, in the same way that tool results are untrusted.